A front-end developer named Kofi asks Claude Code in VS Code to redesign a settings form. Claude asks him to choose between layouts, and he finds it hard to pick from short labels alone. Later he can't remember which options he chose.

Claude Code 2.1.286, released on September 30, 2026, added two features to the VS Code extension for this. Question cards, the cards in the chat panel where Claude asks you to pick among options, gained option previews: the mockup or snippet for the highlighted choice appears beside or under the options. Kofi can highlight each layout in turn and compare before answering.

After he answers, a Questions row appears in the conversation, listing each question Claude asked along with his picks, so his decisions stay on record in the chat.